**I'm planning a company-wide move to Claude Opus 5.6. How do I sort our projects into migration tracks?**

Sort first by product, then by current model.

Projects on Claude Managed Agents form their own track, with separate steps for moving an agent to a new model.

Messages API projects follow the changes and checklist for their starting model. Those exist for Claude Opus 5.5, 5, 4.8, 4.7, 4.6, 4.5 and 4.1, and for Claude Sonnet 5, 5.5 and 5.6. Older projects have two rules. An Opus model earlier than Claude Opus 4.1 uses the Claude Opus 4.1 path. A Sonnet model earlier than Claude Sonnet 5 goes through the Claude Sonnet migration guide first.